**Is there a government discount on Claude now? What does it cover?**

Yes. On October 27, 2026, Anthropic announced a new agreement with the General Services Administration (GSA) that gave government agencies 40% off three offerings: Claude Enterprise, Claude for Government, and the Claude API. The announcement ran under the headline "A new GSA agreement gives government partners 40% off Claude." At the time of the announcement, the discount applied when agencies bought directly from Anthropic, and Anthropic said purchases through cloud providers would qualify in the coming months.